**Why taps run freely but an app launch can still prompt**

Claude may tap, type, and take screenshots on a simulated iPhone without stopping to ask, then request approval when it launches the app. The two kinds of action answer to different controls. Taps, typing, and screenshots need no prompt once you've allowed the device, while the launch is approved according to the session's permission mode. That split defines device consent in Claude Code Desktop's iOS Simulator pane, which is in public beta on macOS.